**Which Claude Code feature started Desktop sessions from tasks sent on a phone?**

Sending a task from a phone and having it open as a Claude Code session in the Desktop app was the job of a feature called Dispatch. That feature is now retired. Anyone who remembers handing work from a phone to the Desktop app in this way is thinking of Dispatch, which is no longer a current part of Claude Code.